**Q: I've finished a few Claude Academy courses and expected Claude to see my badges once I added the connector. Why does it show nothing?**

The Claude Academy connector only reads public learning content, meaning the courses, lessons, tutorials, and use cases on the site. It has no account or sign-in and doesn't know who you are, so your progress and completion badges don't appear through it. Missing badges in the chat are expected behavior and not a connection fault. To see your progress and completion badges, sign in at academy.claude.com.